Kenji fixed a bug in one file of the Anthropic C# SDK, and his reviewer replied that the patch covered only half of the problem. He had changed the one place where he saw the failure and wonders what he missed.

He missed the other copy. CLAUDE.md in `anthropics/anthropic-sdk-csharp` warns that a lot of hand-written logic exists twice, once stable and once beta. Examples are `AnthropicClientExtensions` with `AnthropicBetaClientExtensions`, and `MessageContentAggregator` with `BetaMessageContentAggregator`. The platform packages duplicate plumbing too: Bedrock and Vertex each have request validation and URL rewriting, and SigV4 signing appears in both `Anthropic.Aws` and `Anthropic.Bedrock`. A fix therefore usually needs applying to every copy. If Kenji patched `MessageContentAggregator`, he checks `BetaMessageContentAggregator` next. Had he changed the signing in `Anthropic.Aws`, he would look at `Anthropic.Bedrock` as well.